**Using AWS keys to read a vault credential with curl**

An AWS access key ID, secret access key and session token can authenticate a curl request for a vault credential, with the workspace ID sent in its own header. Four curl options carry these values:

```bash
--aws-sigv4 "aws:amz:$AWS_REGION:aws-external-anthropic" \
--user "$AWS_ACCESS_KEY_ID:$AWS_SECRET_ACCESS_KEY" \
-H "x-amz-security-token: $AWS_SESSION_TOKEN" \
-H "anthropic-workspace-id: $ANTHROPIC_AWS_WORKSPACE_ID"
```

The first three provide SigV4 authentication. They come from the example call to the beta Retrieve a Credential endpoint on Claude Platform on AWS.